# Incident review: a sync job's `400` errors on Claude Platform user profile updates

**Background.** A team keeps one Claude Platform user profile per end customer and syncs account changes with `POST /v1/user_profiles/{id}`. Its new sync job retrieved a profile, edited it in memory, and posted the result back. Updates failed with `400`, and after a partial fix a stale metadata key refused to go away.

**Cause 1: echoing enforcement fields.** The posted body included `enforcement_status` and `enforcement_actions`, which report Anthropic's restrictions and bans. Anthropic sets both, and the API returns `400` for any create or update request that contains either one. The team's own verdict on an account belongs in `external_user_details.account_status`, which is separate.

**Cause 2: `null` as an eraser.** To blank a field in `external_user_details`, the job sent `null`. Values there can be replaced but not cleared, and `null` is rejected with `400`.

**Cause 3: omission as deletion.** The job left `trial_cohort` out of `metadata` and expected it to vanish. Because `metadata` merges key by key, an omitted key is kept, a sent key overwrites its stored value, and an empty string deletes the key.

**Fix.** The endpoint changes only what is sent, so the job now sends only the differences. With the Python SDK, suspending an account and dropping the key looks like this:

```python
client = anthropic.Anthropic()

profile = client.user_profiles.update(
    profile_id,
    external_user_details={"account_status": "suspended"},
    metadata={"trial_cohort": ""},
)

print(profile)
```

For a rebrand, the job sends `name`, which replaces the stored value, as `access_type` also does.